List Connector Request Blocks and Get Connector Request Block are the two read endpoints for Connector Request Blocks in the Claude API's beta Organization reference. A Connector Request Block stops members from asking for a directory connector. The list endpoint returns the organization's blocks, most recently set first, and the get endpoint retrieves the block for one directory connector.

```
GET /v1/organizations/connector_request_blocks
GET /v1/organizations/connector_request_blocks/{directory_connector_id}
```